**Is there a slash command in Anthropic's financial-services repo for finding where AI would pay off across a PE portfolio?**

Yes. The `ai-readiness` slash command belongs to the private-equity vertical plugin in the GitHub repository anthropics/financial-services, and it is defined in `plugins/vertical-plugins/private-equity/commands/ai-readiness.md`. Vertical plugins in that repository bundle skills, slash commands and data connectors by financial-services vertical. The command's front matter states its purpose in one line:

```
description: Scan the portfolio for the highest-leverage AI opportunities
```

The repository's README adds a caution: nothing in the repository is investment, legal, tax, or accounting advice, and its agents draft analyst work product for review by a qualified professional.